After correcting a hostname in `.env`, a sysadmin at a ferry company wonders whether the TLS files on his servers still match. Claude uses this connection to read sailing timetables, and he supplied the certificate himself.

For a Claude Enterprise MCP tunnel with your own server certificate, verifying that match is the first step in deploying a corrected domain or ID. He checks the certificate against the correct domain, which an Owner reads from the tunnel's page in claude.ai. Because the install uses Docker Compose, he also prints the names on each host from the deployment directory and compares them with that domain:

```bash
sudo openssl x509 -in data/tls.crt -noout -ext subjectAltName
```

If a check fails, he renews the server certificate for the correct domain before applying the change. On a research preview tunnel, the procedure holds only for release 3.0.0 or later.